Suppose a client POSTs `tools/call` with id 1 to a Model Context Protocol (MCP) server over Streamable HTTP (revision 2026-07-28) and receives an `InputRequiredResult` instead of the final result. The server is asking for input such as elicitation, described in `inputRequests`. The client collects what was requested and POSTs `tools/call` again, with id 2 in the specification's example, repeating the params from the first call. The final result then arrives. The field added on that second attempt to hold the collected answers is `inputResponses`, part of Multi Round-Trip Requests (MRTR).